A platform team tried Claude in one GitLab project using the shortest recipe available. Their architect, Hélène, now has to roll it out for real, with tighter control and with some groups on AWS and others on Google Cloud.

The manual setup of Claude Code for GitLab CI/CD (currently in beta) is the one recommended for production, and it fits teams that want more control or need enterprise providers. Its first step is provider access:

- **Claude API**: create `ANTHROPIC_API_KEY` and store it as a masked CI/CD variable.
- **Amazon Bedrock**: configure OIDC from GitLab to AWS, and create an IAM role for Amazon Bedrock.
- **Google Cloud's Agent Platform**: configure Workload Identity Federation from GitLab to GCP.

Hélène then adds credentials for GitLab API operations, adds the Claude job to `.gitlab-ci.yml`, and optionally enables `@claude` mention triggers.